Extended thinking and adaptive thinking are two ways of governing a Claude model's reasoning. In extended thinking, a mode from earlier models, the developer sets `budget_tokens` manually. In adaptive thinking, the model itself judges how much to think, and the effort parameter steers that judgment. Claude Sonnet 4.6 supports the adaptive mode, whereas extended thinking is deprecated on Sonnet 4.6.